**Q: What does a proposed change from `/revise-claude-md` look like when Claude shows it to me?**

Each addition appears as a small block with three parts. The `/revise-claude-md` command in the claude-md-management plugin, from Anthropic's claude-plugins-official repository, gives Claude a template with a heading that names the file, a one-line **Why:** reason, and a `diff` code block:

````
### Update: ./CLAUDE.md

**Why:** [one-line reason]

```diff
+ [the addition - keep it brief]
```
````

The `+` prefix marks the line as added text, and the template's placeholder reminds Claude to keep it brief. Claude uses this layout for each addition in the fourth step, before asking for your approval in the fifth.